**Q: Do two participants both have to be presenting before the Zoom Meeting SDK for Windows can measure screen share quality? That's what I figured.**

Only one needs to share. In the Zoom plugin for Claude (`partner-built/zoom-plugin` in Anthropic's `knowledge-work-plugins` repository), the service quality example gives the requirement as at least 2 users in the session, with at least one sharing their screen. The method is `GetSharingConnQuality`, which returns a `ConnectionQuality` enum value for the local user. Passing `true` returns the quality of the screen share the local user is sending, while `false` returns the quality of the screen share being received.

```cpp
ConnectionQuality sentQuality = meetingService->GetSharingConnQuality(true);
ConnectionQuality receivedQuality = meetingService->GetSharingConnQuality(false);
```